Per-minute token caps for fast mode have limiter types of their own on a Claude workspace's `model_group`, one for input (measured cache-aware) and one for output. They can be set only where the Rate Limits API list endpoints show fast mode limits for your organization, so look at a listing first. Then send them to Set Workspace Rate Limits, an endpoint that Claude Platform on AWS doesn't offer, as `fast_itpmca` for input and `fast_otpm` for output.